**The MCP Scientific Computing Interest Group: purpose and origin**

The Model Context Protocol (MCP) community includes a group devoted to science and engineering, called the Scientific Computing Interest Group. Its group type is Interest Group, often shortened to IG, and its mission is to explore how MCP can be used in scientific and engineering workflows.

The group starts from use cases. Practitioners in research and in industry describe what they want to do through MCP, and the group gathers those accounts to find gaps. A gap matters to the group when it would warrant developing an extension or improving the protocol. Findings of that kind may lead to the formation of working groups (WGs), which is a possible result of the group's work and not a guaranteed one.

Breadth is part of the method. One of the in-scope activities is cross-domain use-case determination, which means collecting requirements from several fields and identifying the ones that recur. The fields named are:

- physics
- chemistry
- biology
- earth and climate science
- astronomy
- engineering

If a chemist, an astronomer and an engineer each report the same difficulty when using MCP in their work, that shared difficulty is the kind of recurring requirement the Scientific Computing Interest Group sets out to identify.

The group's initial charter was dated 2026-08-24. It named Cory Kinney, whose GitHub handle is @corykinney, as Facilitator for the initial term.